Before approving any new software, the operations manager of an electrical contracting firm wants an inventory of what comes in the package. He is looking at Zapier for Home Services, a plugin in the Claude marketplace for the office work of home service businesses.

The listing's "What's included" part names six components. `appointment-reminders` texts customers before a visit. `estimate-follow-up` chases quotes and estimates that customers haven't approved. `google-reviews` sends customers a review link when a job is marked complete. `home-services-setup` sets up Zapier by connecting a job system and one lead source. `job-lookup` finds customers, jobs, quotes, estimates and invoices, and adds notes or updates status. `new-lead-intake` captures new leads, adds them to the job system and texts them back.

One more item is listed apart from the six: `SessionStart`, described as "Runs when a session starts". His inventory has six components and that one item.